**Writing a small HTTP wrapper for message threads plus Resumable Messages. Which beta headers does it attach, and can I type the resumption token as always present?**

Attach two beta header values, `message-threads-2026-08-12` and `resumption-2026-10-08`, and attach them to every request of the thread. That includes the request that opens the thread, ordinary follow-up turns, and the continue requests that resume a paused turn.

Type the token as optional. The resumption token is the value you send back to let Claude continue a paused turn, and a response on a Claude API message thread might arrive without one. Your wrapper needs a separate branch for that case, following the Resumable Messages handling for a response that has no token.